A Messages API request with `inference_geo: "global"` can fail with a 400 error even on a Claude 4.6 or later model that supports the parameter. One cause is the workspace itself: if it permits only `"us"`, any request naming a different geography is refused. The workspace setting holding the permitted values is `allowed_inference_geos`. Claude Models on Google Cloud (Anthropic managed) does not let this setting be changed, and all inference geos are allowed there.